For a class of 30 students, quiz marking once cost a teacher 1.5 to 2 hours. Anthropic's case study on Dolly reported that this work became instant, with detailed feedback delivered for every student, and that report writing took 50% less time once AI-generated narrative summaries were in use. The tool behind both changes was Dolly's Claude-powered platform for UK teachers.